**Where does the App Attest setup for Claude actually live in my Swift code? Do I call `DCAppAttestService` myself?**

It lives in Claude for Foundation Models, Anthropic's Swift package for Apple Foundation Models. App Attest lets a genuine iOS or macOS build call the Claude API at `api.anthropic.com` without shipping an API key. Create an app integration in the Claude Console, copy its client ID (`clid_...`), and pass that ID to `.appAttest(clientID:)`. The package requests the challenge, attests the device with `DCAppAttestService`, obtains the access token and renews it, so you write no attestation code.

The package is in beta, needs the OS 27 betas, and its APIs might change. App Attest requires a physical device with a Secure Enclave; in the Simulator, use an API key.